A solo developer keeps a small weather app in a public repository on GitHub. He has no budget for the scanning products large companies buy and assumes automated security checks are out of reach.

Anthropic's article "Preparing your security program for AI-accelerated offense" tells developers without a security team to enable the free security tooling on their code host. It names three GitHub tools: Dependabot, secret scanning and CodeQL. According to Anthropic, they are free for public repositories, catch a meaningful share of what enterprise tools catch, and take minutes to enable. The claim about being free is stated for public repositories, which fits his project. He turns on all three, alongside the article's other steps for small teams: automatic updates, managed services, and passkeys or hardware security keys.